**Q: New to this. In the Claude Bedrock course's eval pipeline, what goes into the function that runs my prompt, and what is it supposed to return?**

That Python function is `run_prompt(prompt_inputs)`. In Claude Academy's "Claude with Amazon Bedrock" course, it receives a test case's inputs and should return the model's response, not the prompt text. The athlete meal plan version is:

```python
def run_prompt(prompt_inputs):
    prompt = f"""
    What should this person eat?
    
    - Height: {prompt_inputs["height"]}
    - Weight: {prompt_inputs["weight"]}
    - Goal: {prompt_inputs["goal"]}
    - Dietary restrictions: {prompt_inputs["restrictions"]}
    """
    
    messages = []
    add_user_message(messages, prompt)
    return chat(messages)
```

The f-string interpolates values such as `prompt_inputs["height"]` into the prompt. The last three lines create an empty `messages` list, pass it and the prompt to `add_user_message`, and return the result of `chat(messages)`.